When a request processes content again even though the prompt cache already held it, Claude Code records a miss. The `Prompt cache (main)` line in `/usage`, available from v2.1.251, reports the count, how long ago the latest one occurred, and the tokens written back to the cache. A hint such as `likely cause: tool definitions changed` may follow for the most recent miss. That hint requires v2.1.260 or later and appears only if Claude Code can identify a probable reason.